**Q: Building an in-house proxy for Claude Desktop on 3P. What's the bare minimum it must implement?**

For Claude Desktop on third-party (3P) to use your proxy as its LLM gateway, the proxy has to implement the Anthropic Messages API. Exactly one endpoint is mandatory:

```
POST /v1/messages
```

That endpoint must support both streaming and tool use, so a version that only returns complete, non-streamed text replies doesn't meet the requirement. Two other endpoints, `GET /v1/models` for model discovery and `GET /api/oauth/usage` for showing users their limits, are optional. After the endpoint works, check your proxy against the gateway requirements for Claude Desktop on 3P as well.